Midway through a long refactoring session, a backend engineer named Kwame adds a rule that warns about a risky shell command. He assumes he must quit Claude Code and reopen it before the rule counts.

No restart is needed with the hookify plugin from Anthropic's claude-plugins-official repository. A hookify rule is a small markdown file in the project's `.claude/` folder, and new or changed rules take effect immediately on the next tool use. The plugin's hooks are already loaded and read the new rules at that point.

The `/hookify` command file also advises testing rules immediately after creating them. For a rule that warns on `rm -rf`, the plugin's README suggests asking Claude to run a command that should trigger it:

```
Run rm -rf /tmp/test
```

Kwame should see the warning message right away, inside the same session.